A freelance developer has wired Zoom transcription into a client's podcast archive, and nothing comes back. She is about to spend the afternoon reading logs line by line and wants a quicker first pass.

The Scribe 5-Minute Preflight Runbook is written for that moment. It is a checklist in the `scribe` skill of the partner-built Zoom plugin for Claude, kept in the GitHub repository anthropics/knowledge-work-plugins, and its opening instruction reads "Use this before deep debugging." She works through it in order: confirm that Zoom Scribe is the right product, confirm credentials, confirm the mode (fast, batch or browser microphone pseudo-streaming), check storage and webhook inputs, and settle the post-processing contract. Then she runs the quick probes and matches her symptom, such as a `401` or a `504`, against the fast decision tree.